A plant manager reads an investigation and asks, "So this is the first time it has happened?" The report behind it had no history of corrective actions to search. The nonconformance report (NCR) contract of the claude-for-manufacturing plugin, in anthropics/claude-plugins-official, forbids that conclusion. When an NCR's `recurrence` is `no_searchable_history`, the `root-cause-capa` skill must state that history could not be searched and must never read it as a first occurrence. The value is kept distinct from `first_occurrence` on purpose, since silence reads as "no recurrence," a much stronger claim than the evidence supports.

If `prior_ncrs_found` is also above zero, the skill must say that prior NCRs exist and that whether a fix held cannot be judged. The contract's sample wording for such an NCR is: "4 prior NCRs on this part; no CAPA records, so whether a fix held cannot be judged."